A team sending Claude traffic through several clouds can place the end customer's user profile ID the same way on most of them. Both Google Cloud offerings (Anthropic managed and Google managed), Claude Platform on AWS, and Anthropic-hosted Microsoft Foundry deployments expect it in a header. For Foundry, the organization link has to exist first. Amazon Bedrock is different, because it takes the ID in the request body. The header that the other four platforms use is `anthropic-user-profile-id`.